**I've been an analyst for years and I'm about to pick up a new name. How would I word a request to Claude's Equity Research plugin for the first full report on it?**

The use you want is called Initiating Coverage in the Claude marketplace listing for the Equity Research plugin. The sample wording given there is:

"Draft an initiating coverage report for Shopify with a bull/bear framework"

That prompt has three parts. It names the document to be drafted, an initiating coverage report; it names the company, which is Shopify in this example; and it specifies a bull/bear framework for the report, meaning one that lays out both the optimistic and the pessimistic case. Drafting such reports also appears in the plugin's general description.